**Who can use Claude in Chrome?**

*Which plan for Claude in Chrome? And how do I get it?*

All paid plan users have access to Claude in Chrome. You use it by installing the Chrome extension. After installation it works with the browser sessions you already have, so a task such as logging sales calls has only a few steps: install the extension, log into Google Calendar and Salesforce in Chrome, and ask Claude to log today's calls. That workflow requires no integrations to configure, since Claude navigates between the two sites through your own logins.